**How can I see what my code should look like after moving to Anthropic Python SDK 1.x?**

*A bullet list of breaking changes never helps me much. I learn faster from old code placed next to new code.*

You'll get that format. The upgrade guide for the Anthropic Python SDK pairs every 0.x to 1.x breaking change with before/after code, so you can match the "before" version to what you have and rewrite it like the "after" version. The same guide supplies the command for upgrading the package, so take the command from there too. The guide is `MIGRATION.md` in the SDK's GitHub repository, at `https://github.com/anthropics/anthropic-sdk-python/blob/main/MIGRATION.md`.